A product manager at a small research startup keeps a folder of diagrams, a list of links to online charts and a screenshot of a trading email. Her team already builds with LlamaIndex in Python, and she wants one worked example that shows whether a Claude model can read all three kinds of input.

The Claude Cookbook notebook "Multi-modal", written by Ravi Theja and published on March 8, 2024, matches that list. It demonstrates `AnthropicMultiModal`, LlamaIndex's Anthropic MultiModal LLM class, which handles image understanding and reasoning. The notebook works through three tasks in order: describing an image stored in a local directory, describing an image fetched from a URL, and parsing structured output from an image into a Pydantic schema. Her diagrams map to the first task, her links to the second, and the email screenshot to the third.